**New to this, sorry if it's basic. I cloned anthropics/claude-cookbooks and want to try the evaluation for the content moderation cookbook. What do I install, and where do I run it from?**

Install two Python packages, `anthropic` and `python-dotenv`, then run the evaluation script from the `capabilities/content_moderation/` folder. The script needs an `ANTHROPIC_API_KEY`.

```bash
pip install anthropic python-dotenv
# from capabilities/content_moderation/ (needs ANTHROPIC_API_KEY):
python evaluation/run_eval.py
```

The path `evaluation/run_eval.py` is relative to `capabilities/content_moderation/`, which is the folder of the cookbook titled "Content policy enforcement with Claude". The script runs the full moderation pipeline against the labeled samples in all three domains and compares each decision to its expected label.